**Q: If a launch involves the public sector, I believe the product-legal review looks past FedRAMP to regimes tied to particular kinds of data. Do I have that right?**

That's right. The government/public sector overlay in the launch-review skill of Anthropic's claude-for-legal repository is a list of regimes that Claude surfaces when a launch involves that sector. Two entries are tied to data type: CJIS for law-enforcement data and IRS Publication 1075 for tax data. The overlay also lists FedRAMP (Low / Moderate / High), FAR / DFARS, CMMC where applicable, state-level equivalents such as StateRAMP, and state procurement rules.